**browser_dom_script.js (claude-quickstarts browser-use-demo)**

`browser_use_demo/browser_tool_utils/browser_dom_script.js` is a JavaScript utility in the browser-use-demo quickstart of the anthropics/claude-quickstarts repository. It was modified on 9/23/25 as an adaptation of this Microsoft Playwright file:

```
https://github.com/microsoft/playwright/blob/main/packages/injected/src/ariaSnapshot.ts
```

The script adapts Playwright's accessibility tree generation for use with the browser tools API. Its accessibility tree extraction includes element reference tracking, visibility filtering and YAML-formatted output.